**Q: Surely the Claude Code session that wrote the code is its best reviewer, since it has all the context? Why start over with a fresh one?**

A fresh session or sub-agent is useful because it lacks that history. It has no memory of how the code was built and no stake in the approach that was taken. That lets it catch the problems that the original run talked itself past. A second reviewer with fresh eyes finds what the author rationalized away.

For an unsupervised Claude Code run, open a new session or sub-agent and have it review the changed code cold. It is the same kind of sub-agent code review that you'd run before a pull request, and it's worth doing on anything that matters.